**I'm new to this. My interactive setup command works, but people say they get lost partway through all the prompts. How can I make it easier to follow?**

A confusing flow has its own entry in the troubleshooting guide of the command-development skill, which belongs to the plugin-dev plugin in anthropics/claude-plugins-official. It applies to Claude Code slash commands that ask questions through the AskUserQuestion tool, and it recommends four fixes. Cut down the number of questions. Put related questions together in groups. Insert some explanation between one stage and the next. Show progress through the workflow, so that users can tell where they are in it.